**Questions and Answers: Claude, Code, and Security at an Investment Firm**

The answers below report what Anthropic's guide "The AI investment firm" says in its back-office chapter on engineering, data, and security.

*At what point in development do engineers use Claude?*
At each stage of the software lifecycle, according to the guide.

*What does Claude do with code?*
The guide names three kinds of work. Claude writes code together with unit and smoke tests, it reviews changes, and it checks changes for security issues.

*Can refactoring happen outside working hours?*
The guide says that it can. Refactors can run overnight as fleets of agents, meaning many agents working on the job. Two limits apply to every agent in the fleet: an isolated workspace and a budget cap.

*Is Claude's security role limited to checking code changes?*
No. Security teams also work with Claude in three kinds of exercise: red-team (attack), blue-team (defense), and purple-team (the two combined). In addition, agents handle alert enrichment and triage for the security operations team.

*What results does the guide claim for the back office?*
It gives one outcome for each of three groups. Engineering teams build more, junior engineers begin from the house standard, and the security team is able to inspect the controls that surround Claude.